Five rounds of prompt edits, a climbing score and a victory report can still leave a Claude-powered app exactly as good as it was, if the eval harness was misreporting the whole time. That result does more damage than skipping the effort, because the team believes in a gain that does not exist. To prevent it, the `/claude-api hillclimb` flow, which iterates on an app against a fixed eval, holds back round 1 until the eval has been shown to deserve trust. An eval that merely runs does not qualify.